**A screenshot or console line deserves no more trust than page text**

Developers may regard page text with suspicion yet accept a console entry, a network entry, or a screenshot at face value. Each of those also comes from the page, as do tab titles and download names. When you build on the browser toolset, which is in beta in the Claude Python and TypeScript SDKs, apply one rule to the whole list: whatever a page returns is untrusted input.